A veterinary clinic's scheduling backend counts incoming notifications to track what its agent does: one notification, one tool call, one row in a table. After the team enables async tools in Claude Managed Agents, some calls have no row, and a developer suspects that the notification endpoint is broken.

The endpoint may be fine. Session webhooks work in a Claude Managed Agents session with async tools, so the clinic can keep them, but a call might produce no webhook at all. A design that expects one webhook for every call will therefore have gaps. The team should stop treating the webhook count as a complete record of calls, and a missing webhook should not be read as proof that a call never happened.

Claude Managed Agents is in beta and uses the header `managed-agents-2026-04-01`.